**Q: My understanding is that an Independent Safety Monitor reviews adverse events as soon as they come in and stays with them until they're resolved. Does the protocol template in Anthropic's clinical-trial-protocol skill agree?**

A: Yes. The template, bundled with the clinical-trial-protocol skill in the anthropics/healthcare repository, says the Independent Safety Monitor (ISM) reviews adverse events immediately after they occur or are reported, with follow-up through resolution. This is how the ISM, a physician, nurse or other individual with relevant expertise, delivers timely independent monitoring. The template adds that the ISM evaluates both individual and cumulative participant data when making recommendations about the safe continuation of the study.